Scheduling code for Claude Managed Agents may target a machine whose SDK has no `client.beta.deployments` or `client.beta.deployment_runs`, or whose CLI lacks `ant beta:deployments`. The gap exists because deployments arrived later than the other Managed Agents features. In Python, `hasattr(client.beta, "deployments")` reveals whether the methods exist, and `ant beta:deployments --help` does the same for the CLI. Without them, a deployment can still be created over plain HTTP, with an upgrade note marking what later simplifies to SDK calls. The request carries the beta header `managed-agents-2026-04-01` and goes to `POST /v1/deployments`.